**The error Claude Desktop gives me for a failed SSH connection is only a few words. How do I see the whole thing?**

Claude Desktop offers two ways to read the full error after an SSH connection fails. On the error card, select **View details**. Alternatively, open **Technical details**, which sits under the **Test connection** button.

**View details** is worth opening even if you plan to debug elsewhere. If it shows an `ssh` command, you can run that command in a terminal on your computer to see whether the connection fails outside Desktop too. For a proxy or jump host failure, it is also where you read the output of the jump host or the `ProxyCommand`.